**Q: Great news, my first `drop_block_probe.py` run found zero dropped blocks! Can I call our Claude API harness safe?**

Before celebrating, look at how many thinking blocks were replayed. Preserved thinking, on models such as Claude Fable 5.1, verifies replayed thinking blocks against the conversation that produced them. If your test slice (the captured requests you replay) never sends a thinking block back, nothing gets verified. The score is perfect and proves nothing about your harness.

`drop_block_probe.py` warns when a conversation's maximum replayed-thinking count is zero. Check that number first, and do so on every run, including the runs after a fix. A suspiciously clean result should make you doubt the slice before you draw conclusions about the harness.